`user_profile_id` appears in the `BetaWorkspace` object that the Claude API returns from the beta Create Workspace endpoint (`POST /v1/organizations/workspaces`). It is the ID of the user profile attached to the Workspace, or null when the Workspace has none. An attached profile affects all inference traffic: every inference request made through a Workspace that has a user profile must name that profile.